**`read:plugins` and `write:plugins` for a release pipeline**

`read:plugins` and `write:plugins` are the two scopes that an Enterprise Admin API key needs when a CI release pipeline publishes plugin builds through the Plugins API, which is available to Claude Enterprise organizations only. The key must hold both. The target plugin has requirements too: it must be owned by the organization, and it must live in a `manual` marketplace. A marketplace that is synchronized from Git cannot be the destination, because it accepts no uploads.